**Before I write a parser: what does a Plugin look like in the List Plugins response?**

The sample Plugin for `GET /v1/organizations/plugins` (Plugins API, Claude Enterprise organizations without HIPAA readiness enabled) has `type: "plugin"` and an `id` prefixed `plugin_`. Its other fields are:

- Naming: `name`, `display_name`, `description`
- Contents: `components`, `content_scan`
- History and ownership: `created_at`, `created_by`, `updated_at`, `owner`, `marketplace_id`
- Versions: `manifest_version`, `latest_version_id`, `served_version_id`, `served_version_pinned`
- Others: `reach`, `organization_installation_preference`, `organization_installation_preference_inherited`

Here is an excerpt with a `skill` component and the scan result:

```json
{
  "id": "plugin_01JyHfbRkZvD1gW7oTqXc3Ne",
  "type": "plugin",
  "components": [
    {"description": "description", "name": "review-pr", "type": "skill"}
  ],
  "content_scan": {
    "assessment": "warn",
    "reason": "credential_exposure",
    "status": "completed"
  }
}
```

Plugins are returned inside the response's `data` array.